The Verification Portal is the first route for adding Anthropic's record that your organization doesn't process protected health information (PHI): when it asks about PHI, follow its prompts. When no such question appears, your Anthropic account team can add the record on request. Enterprise Frontier Safeguards (EFS), in beta on Claude Platform on AWS, needs this record before access is granted, and the record rules out HIPAA readiness. With both a Business Associate Agreement and Legacy Zero Data Retention, use neither route for your current organization.